`upload_document_ids` is a parameter of `BetaLocalFilePolicy`, the file policy that the Anthropic Python SDK ships for the browser toolset (`browser_toolset_20260801`). Its value is a list of Files API document IDs, and those are the documents the model may attach in an upload. It sits alongside `upload_roots`, which names directories. Uploads also require the `file_upload` member to be enabled in `configs`, implemented by the driver and paired with a `confirm` callback.

```py
from anthropic.tools.browser import BetaLocalFilePolicy

file_policy = BetaLocalFilePolicy(
    upload_roots=["/task/uploads"],
    upload_document_ids=["file_011CNha8iCJcU1wXNR6q4V8w"],
    download_dir="/task/downloads",
)
```